The ZDR status of interleaved thinking is "eligible." ZDR stands for zero data retention, and interleaved thinking is the Claude Platform feature through which Claude reasons about a tool result before its next call or answer. One qualification is attached to that status: restrictions apply to Covered Models, so the eligibility is not unconditional for models in that group.